A meeting that should remain in one known language, an app for which language switching is unwelcome, and a team that wants its downstream transcript processing to be more predictable all point to the same Zoom RTMS option. For each of these cases, the Zoom Plugin for Claude advises disabling Language Identification (LID) in the transcript media handshake by sending `enable_lid: false`, which fixes the transcript to `src_language`.